**I'd honestly prefer that Claude Code not launch at all if the sandbox is broken, because I'll never notice it quietly running without one. Can I make the sandbox mandatory?**

Yes. Set `sandbox.failIfUnavailable` to `true` in `~/.claude/settings.json`:

```json
{
  "sandbox": {
    "failIfUnavailable": true
  }
}
```

With this setting, Claude Code refuses to start when the Bash sandbox fails its startup check, for example when bubblewrap isn't installed on Linux or WSL2. Without it, the default applies, and Claude's commands run unsandboxed in that situation. The setting addresses the startup check, while other ways out of the sandbox have their own controls: `sandbox.excludedCommands` lists commands that run outside it, and strict sandbox mode keeps Claude's retries inside it.